**Connecting a Claude Agent SDK agent to external tools**

External tools reach an agent built with the Claude Agent SDK through MCP. The developer configures the external tool servers in the options object that `query()` receives, in the same place as the model, the working directory and the turn cap. In Python the option for these servers is `mcp_servers`. TypeScript code uses the camelCase form, `mcpServers`.